Four jobs in Claude's DataHub Skills plugin are given to agents. Catalog queries against DataHub are executed by `metadata-searcher`. Research on a source system for a connector comes from `connector-researcher`. Validation scripts are run and their output analyzed by `connector-validator`. Verifying before re-review that a PR author dealt with previous review comments falls to `comment-resolution-checker`. These four names make up the list of agents on the plugin's Claude marketplace page.